`claude auth login --sso` is the Claude Code CLI command an affected person re-runs once an SSO/SCIM email mismatch with Ping Identity has been fixed. A Console organization adds the `--console` flag:

```
claude auth login --sso
claude auth login --console --sso
```

After signing in, confirm that the email matches the person's provisioned seat. The step applies to Enterprise plans and Console organizations using SCIM provisioning where Claude Code authentication was affected.